**Cloud session + skill synced from claude.ai. Do the `!` lines run?**

They can. The `!` commands are the shell command lines in a skill's body, the Markdown part of `SKILL.md` below the frontmatter. When the skill was synced from your claude.ai account and Claude Code is running in a cloud session, those commands are able to run, subject to the usual permission checks.

Don't assume the same result everywhere, because handling of a synced skill's body depends on where the session runs. A Cowork session on your desktop, for instance, replaces each `!` command line with a placeholder instead.